A cached conversation with Claude may open with routine questions and later turn to a problem that calls for deeper reasoning, or move the other way. Under adaptive thinking on Claude Platform, Claude chooses for each request whether and how much to think, with the effort level as the main control. When the right depth shifts partway through such a conversation, the feature to reach for is per-message effort.